**`/login` and the Claude Code refresh lock**

The `/login` command signs you in to Claude Code again, and it doesn't wait on the refresh lock, the lock that Claude Code processes on one machine share when renewing an expired claude.ai login. That makes it the fix when `Could not refresh your login because another Claude Code process is refreshing it (or exited mid-refresh)` comes back even though no other Claude Code process is running.